**Two kinds of user message, two outcomes for thinking**

An agent can return tool output several times in a row and its thinking blocks, Claude's reasoning for the turn in progress, stay in the context. Those messages carry a `tool_result`, so they remove nothing. The moment the user sends something else, such as a fresh line of text, the earlier blocks are removed. This split is the rule for thinking stripping in the Claude API. It describes the default of Claude Haiku 4.5, along with Claude Sonnet 4.5, Opus 4.1, Opus 4 and Sonnet 4 on any platform that continues to serve them.